A field geologist writes analysis scripts with Claude Code from a remote camp, over a slow link that also goes through a proxy. Requests sometimes time out before any reply begins, and he has been resending them by hand.

`API_TIMEOUT_MS` is the variable to raise when requests time out on slow networks or through a proxy. It is the time in milliseconds that each API request attempt has to receive its response headers. The default is 600000, or 10 minutes, and the maximum is 2147483647. On his Windows laptop he doubles it in PowerShell:

```powershell
$env:API_TIMEOUT_MS = "1200000"
claude
```

For streaming responses, the clock covers only the wait for headers and doesn't limit how long the stream runs afterward. With a positive value, each attempt at a non-streaming request has to finish within that time.